Priya maintains a large logistics codebase, and she had heard that a new model could hold far more of a project in view at once. It did not show up in her Claude Code sessions, and she wondered why.

The model was Claude Sonnet 5, and access required updating to Claude Code 2.1.197. That release introduced Claude Sonnet 5 as the default model in Claude Code, with a native 1M-token context window. The changelog entry listed promotional pricing of $2/$10 per Mtok (million tokens) through August 31.

A follow-up arrived in Claude Code 2.1.201, which changed how harness reminders reach this model: Claude Sonnet 5 sessions stopped using the mid-conversation system role for them. So Priya needed at least 2.1.197 to get Claude Sonnet 5, and 2.1.201 to get the change to harness reminders.